**Where a client finds problems with an MCP task**

A client working with MCP tasks, the pollable handles that a server can return in place of a final `tools/call` result, has two places to look when something goes wrong. A protocol-level issue comes back as an ordinary JSON-RPC error. Trouble in executing the underlying request shows up in the status of the task itself. The first kind is called a protocol error and the second a task execution error in SEP-2663, the Tasks Extension proposal created 2026-04-27. That document is Final and does not reflect later protocol changes; the current specification is authoritative.